**Worked example: a vendor SOW through /ip-clause-review**

A lawyer using the ip-legal plugin from Anthropic's claude-for-legal repository wants the IP terms of a statement of work (SOW) reviewed and runs the ip-clause-review skill:

```
/ip-legal:ip-clause-review ~/Documents/vendor-sow.pdf
```

Claude begins by loading the practice profile, the plugin's CLAUDE.md file. The skill's pre-delivery checklist later tests that this happened and that the memo's jurisdiction note matches what the profile says. Because the document is an SOW, the assignment gap check runs ahead of everything else, as it also would for an employment, consulting or work-for-hire agreement.

Suppose the ownership clause can be read as giving the deliverables to either party. The skill does not let Claude quietly pick a reading. Claude flags the clause for attorney review and lays out the factors on each side. It would do the same if it were unclear whether the drafter's wording accomplished the stated intent.

Suppose the review also rates one issue 🔴 and another 🟠, the top two severity levels. Both need specific replacement language before the memo can be delivered. The checklist further demands a cross-clause consistency pass, so Claude compares provisions with each other, asking for instance whether the warranties cover everything the license grant covers.

The output ends with the next-steps decision tree from the profile's `## Outputs` section. Claude starts from the five default branches (draft the X, escalate, get more facts, watch and wait, something else), treats them as adjustable, and tailors them to this SOW's findings. The lawyer chooses among them.